Some lawyers act for plaintiffs on one matter and for defendants on the next, so a single setup answer cannot cover all their work. Anthropic's litigation-legal plugin (anthropics/claude-for-legal) handles the "both" and "varies" answers in two stages. Its cold-start interview records a default side first. Later, whenever plaintiff or defense posture would alter what is produced, the question is raised again for that matter by `chronology`, `claim-chart`, `demand-draft`, `matter-intake` or `subpoena-triage`.